# Delete, Archive or Redact: picking the call in the Anthropic Go SDK

The beta vault and memory services of the Anthropic Go SDK offer three differently named operations, `Delete`, `Archive` and `Redact`, and which ones exist depends on the resource. Start from the thing you want to act on.

**A credential in a vault.** You have two separate choices on `client.Beta.Vaults.Credentials`. `Delete` issues DELETE /v1/vaults/{vault_id}/credentials/{credential_id} and gives you an `*anthropic.BetaManagedAgentsDeletedCredential`. `Archive` issues POST /v1/vaults/{vault_id}/credentials/{credential_id}/archive and gives you an `*anthropic.BetaManagedAgentsCredential`.

**A whole memory store.** The same pair exists on `client.Beta.MemoryStores`. Deleting uses DELETE /v1/memory_stores/{memory_store_id} and returns `*anthropic.BetaManagedAgentsDeletedMemoryStore`. Archiving uses POST /v1/memory_stores/{memory_store_id}/archive. Each call takes the `memoryStoreID` and its own params type, `anthropic.BetaMemoryStoreDeleteParams` or `anthropic.BetaMemoryStoreArchiveParams`.

**One memory inside a store.** Of the three operations, `client.Beta.MemoryStores.Memories` has only `Delete`. It sends DELETE /v1/memory_stores/{memory_store_id}/memories/{memory_id}, and the result type is `*anthropic.BetaManagedAgentsDeletedMemory`.

**One memory version.** Here the operation is `Redact`, on `client.Beta.MemoryStores.MemoryVersions`. It posts to /v1/memory_stores/{memory_store_id}/memory_versions/{memory_version_id}/redact and returns `*anthropic.BetaManagedAgentsMemoryVersion`.

| Resource | Delete | Archive | Redact |
|---|---|---|---|
| Vault credential | yes | yes | no |
| Memory store | yes | yes | no |
| Memory | yes | no | no |
| Memory version | no | no | yes |

```go
// redactParams is an anthropic.BetaMemoryStoreMemoryVersionRedactParams
version, err := client.Beta.MemoryStores.MemoryVersions.Redact(ctx, memoryVersionID, redactParams)
```